Reviewing a colleague's pull request, a team lead wants a quick count to check that each listener class implements everything Zoom demands. The project is pinned to Zoom Windows SDK v6.7.2.26830.

For that version, the Zoom plugin's build-errors guide in Anthropic's knowledge-work-plugins repository lists the totals. `IMeetingServiceEvent` requires 9 methods, made up of 8 plus 1 that is WIN32-specific. `IAuthServiceEvent` requires 6 methods, made up of 5 plus 1 that is WIN32-specific. `IZoomSDKRendererDelegate` requires 3 methods. WIN32-specific methods are those the SDK includes under `#if defined(WIN32)`; for `IMeetingServiceEvent` that method is `onAppSignalPanelUpdated`.

These counts apply to v6.7.2.26830. The guide notes that other SDK versions may require different methods, so a project on another version should check that version's headers.